**What can I see about one person's spending cap via the Claude Enterprise Admin API?**

Three things are readable for each member of a Claude Enterprise organization. The first is the member's effective spend limit, meaning the limit that applies to that person. The second is where that limit comes from. The third is the member's spend so far this month. An admin who is looking into one member's situation can therefore use the Claude Enterprise Admin API to get the limit in force, its origin, and the current month's spend, and can compare the spend against the limit.